Python analysis that Claude performed in the legacy sandbox, such as calculations over an uploaded dataset, runs the same way after the Claude API request switches to a current code execution tool version. Workflows built purely on Python need no modification. What does shift is the set of response block types, which means that any code inspecting those blocks deserves a review during the upgrade. This backward compatibility covers the move from `code_execution_20250522` to `code_execution_20250825` or later.